Anthropic's Founder's Playbook, a guide to building an AI-native startup, defines the exit condition of the MVP (minimum viable product) stage as genuine evidence of product-market fit. By this the guide means proof that a specific, identifiable group of users has found the product valuable enough to do one of three things: return to it (retention), pay for it (revenue), or tell others about it (referral).